To supply a login hint for OAuth sign-in to Vertex from Claude Desktop, an administrator adds a string to the managed configuration. Written as JSON, for a local file or bootstrap remote delivery, the string is `loginHint` within `inference.credential`:

```json
{
  "inference": {
    "credential": {
      "loginHint": "<string>"
    }
  }
}
```

Under plist or registry deployment, the same hint is the MDM key `inferenceVertexOAuthLoginHint`. It was introduced on 2026-06-11, in Claude Desktop v1.12603.0.